Mei, a graduate student, is setting up Remote Control in Claude Code when its confirmation appears in her terminal. She flips to her browser to check something, then switches back with a keyboard shortcut. Her first keypress seems to do nothing, and she suspects the dialog has frozen.

The short pause is deliberate. Claude Code 2.1.281, released September 23, 2026, improved the Remote Control confirmation so that its options became briefly inactive again once the terminal window regained focus. The purpose was to keep a key pressed during the switch back from answering the confirmation by accident. Mei only needs to wait a moment after returning to the terminal and then make her choice. She can check that her installation is 2.1.281 or later by running `claude --version`.